Reading only certain page ranges of a PDF became possible in version 0.2.30 of the Claude Agent SDK for TypeScript. The range goes in the optional `pages` field of `FileReadToolInput`, and page-extracted results use the `parts` output type of `FileReadToolOutput`. Developers who need to control debug logging from code got two options in that version as well, named `debug` and `debugFile`.